# Design note: tools and guardrails for an agent built on the Claude Agent SDK for Python

**Goal.** The agent needs calculator tools, an existing external MCP server and shell access, and it must never run `foo.sh`.

**Calculator.** These tools move from a separate stdio process into the application. We import the functions, wrap them with `create_sdk_mcp_server`, and pass the resulting object where the stdio dict used to be.

**External server.** `external-server` stays a subprocess. The SDK allows in-process and external servers in a single `mcp_servers` dict, so both entries sit together.

**Shell restriction.** We use a hook, a Python function that the Claude Code application calls at specific points of the agent loop. Claude the model doesn't invoke it, and it can provide deterministic processing plus automated feedback for Claude. Hooks are registered in the `hooks` option, which maps an event name to a list of `HookMatcher` objects.

```python
from claude_agent_sdk import (
    create_sdk_mcp_server, ClaudeAgentOptions, ClaudeSDKClient, HookMatcher
)
from my_tools import add, subtract  # Your tool functions

calculator = create_sdk_mcp_server(name="calculator", tools=[add, subtract])

async def check_bash_command(input_data, tool_use_id, context):
    if input_data["tool_name"] != "Bash":
        return {}
    if "foo.sh" in input_data["tool_input"].get("command", ""):
        return {
            "hookSpecificOutput": {
                "hookEventName": "PreToolUse",
                "permissionDecision": "deny",
                "permissionDecisionReason": "Command contains invalid pattern: foo.sh",
            }
        }
    return {}

options = ClaudeAgentOptions(
    mcp_servers={
        "calculator": calculator,
        "external": {"type": "stdio", "command": "external-server"},
    },
    allowed_tools=["Bash"],
    hooks={"PreToolUse": [HookMatcher(matcher="Bash", hooks=[check_bash_command])]},
)

async with ClaudeSDKClient(options=options) as client:
    await client.query("Run the bash command: ./foo.sh --help")
    async for msg in client.receive_response():
        print(msg)
```

**Expected behavior.** Listing Bash in `allowed_tools` auto-approves the tool, but the hook still blocks `./foo.sh --help`. A harmless command such as `echo 'Hello from hooks example!'` goes through.

**Entry point.** `ClaudeSDKClient` is the choice here because it enables custom tools and hooks, unlike `query()`.